Hoping for looser limits, the maker of a crossword-hint app considers replacing per-block reuse tags with the single request-level option. Her prompts are short, and she wonders whether the simpler option stores smaller prompts or bills them differently.

It does neither. In Claude's prompt caching, explicit breakpoints (`cache_control` on content blocks) and automatic caching (one top-level `cache_control`) run on the same infrastructure. Four things are identical for both:

- pricing, including writes at 1.25x base input for 5 minutes and 2x for 1 hour
- minimum token thresholds
- context ordering, with prefixes built from `tools`, then `system`, then `messages`
- the 20-block lookback window, which caps the positions checked per breakpoint when searching for an earlier cache entry

What changes is who places the breakpoint. Availability also differs, since Amazon Bedrock (`bedrock-runtime`) lacks automatic caching.